CMEK (customer-managed encryption keys) ties certain data that Claude stores to a key in the customer's own cloud key service, so actions on that key have consequences for the data. Deleting the key leaves Anthropic unable to recover the data it protects. Disabling the key takes hold within about an hour, after which Anthropic can no longer decrypt that data.